The project-starter component is included in AI School by MakeBox, a learning plugin in the Claude marketplace. It helps a learner start their own AI project, supplying a Markdown project structure and copyable prompts that come from the school. According to the listing, it is meant for tasks such as setting up a project folder or writing an `AGENTS.md` file.